A request for a report, briefing, literature review, comparison or fact check is the stated occasion for using one component of a Claude marketplace plugin. By its own description, that component responds to a research question with "figures and quotes taken from the text of the sources." Its name is research-report, and it comes with the Research Report Writer plugin listed on claude.com.